**Evidence in an Eval Audit: What to Open and What to Count**

Auditing an eval for a Claude API application means answering concrete questions, and every answer needs evidence. The evidence is the eval's real code, config and data. A README that says "500 unique, balanced cases" settles nothing until the case file has been loaded and counted.

Task design, the part of the audit concerned with the cases, asks two kinds of question. For a single case, it asks what is being requested and what counts as correct. For the whole set, it asks whether the cases can distinguish between the systems being compared.

Counting comes first. A short script run over all cases should report:

1. how many are exact or near duplicates, as a rate;
2. how evenly labels or categories are represented;
3. how prompt lengths and expected-answer lengths are distributed;
4. whether rows fit the schema, and how many fields are missing;
5. which rows are obviously malformed.

Reading comes second, on a sample of twenty to fifty cases. When cases carry tags, the draw is stratified across `tags[0]`; without that field, it is uniform at random. In Python:

```python
import random
from collections import defaultdict

def draw(cases, n=30):
    if not all(c.get("tags") for c in cases):
        return random.sample(cases, min(n, len(cases)))
    groups = defaultdict(list)
    for c in cases:
        groups[c["tags"][0]].append(c)
    k = max(1, n // len(groups))
    return [c for g in groups.values()
            for c in random.sample(g, min(k, len(g)))]
```

The per-case checks, such as whether the success criteria are unambiguous, are then applied to the drawn cases. With very uneven or numerous groups, confirm that the final sample still lands between twenty and fifty.